**Q: I'm new to the Claude API and working in C#. How do I set up the thing that runs my tools in a loop, and how do I read its messages?**

You want the tool runner, a beta feature of Anthropic's C# SDK that executes tools when Claude calls them and manages the conversation. Create it with `client.Beta.Messages.ToolRunner`, which takes the request parameters, a collection of tools, and a `maxIterations` bound on the loop. Read the responses with `await foreach`. Here `getWeatherTool` is a tool you have already defined with the SDK helpers:

```csharp
var runner = client.Beta.Messages.ToolRunner(
    new MessageCreateParams
    {
        Model = Model.ClaudeOpus5_6,
        MaxTokens = 1024,
        Messages = [new BetaUserMessageParam { Content = "What's the weather in San Francisco?" }],
    },
    [getWeatherTool],
    maxIterations: 10
);

await foreach (var message in runner)
{
    // Read each response message here.
}
```

Each pass hands your loop body one response message from the Messages API.